Less than 5 minutes to first success is the target for a README's quick start. The same outline asks a README to say what the project is and why it exists, to cover configuration and usage, and to include a contributing guide. These four items come from the `documentation` skill of the Engineering plugin in anthropics/knowledge-work-plugins.